**Questions for Reviewing a Command Before Marketplace Release**

An author preparing a Claude Code slash command for distribution can review it against the patterns in `marketplace-considerations.md`, a reference of the command-development skill in the plugin-dev plugin (repository anthropics/claude-plugins-official).

*Does the command adjust for Windows?* After detecting the platform into a `PLATFORM` variable, the reference's example branches like this:

```
if [ "$PLATFORM" = "Windows" ]; then
  # Windows-specific handling
  PATH_SEP="\\"
  NULL_DEVICE="NUL"
else
  # Unix-like handling
  PATH_SEP="/"
  NULL_DEVICE="/dev/null"
fi
```

*Are dependencies documented?* The recommended place is an HTML comment that separates required tools from optional ones and notes that feature availability depends on installed tools. The sample requires git 2.0+ for version control and jq 1.6+ for JSON processing, and treats gh (the GitHub CLI, for PR operations) and docker (for containerized tests) as optional.

*What does a first-time user see?* The onboarding template, with `allowed-tools: Read, Write`, tests `if [ ! -f ".claude/command-initialized" ]`. A missing marker file triggers a welcome, an explanation of the command's purpose, a quick start covering basic usage plus the `help` and `examples` arguments, and setup notes. The marker is then created and the request proceeds.

*How do users learn about further options?* Progressive feature discovery means showing a tip after the main functionality. The sample mentions a `--fast` flag and a `tips` argument for more tips.

*What is shown after a failure?* The reference recommends diagnostic information that helps debugging, along with a request to include it when seeking support. The environment portion reports the platform with `$(uname)`, the shell with `$SHELL`, the working directory with `$(pwd)` and the command with its arguments through `$@`.